On a workstation in a factory test lab, technician Mbali uses Claude Code plugins that were fetched from a git server the machine can no longer reach. Each time the plugin list tries to update, it fails, and a fresh download would fail in just the same way.

Setting `CLAUDE_CODE_PLUGIN_KEEP_MARKETPLACE_ON_FAILURE` to `1` suits this case. When a marketplace refresh can't reach or authenticate to the remote, Claude Code skips the re-clone attempt and keeps using the existing marketplace checkout, the local copy already on disk. The variable is useful in offline or airgapped environments.

Mbali adds it to `~/.claude/settings.json`, where it applies however `claude` is launched:

```json
{
  "env": {
    "CLAUDE_CODE_PLUGIN_KEEP_MARKETPLACE_ON_FAILURE": "1"
  }
}
```